After a script has been modified, the natural next step is to run it and look at the result. In the Claude API these two steps map to two tools that work well together. Claude makes the edit with the text editor tool, which views and modifies text files. The run is then requested with the bash tool: Claude names the shell command, and the developer's application executes it in its own session and reports the output.